Tomasz edits his prompts in vim mode and wrote a script that prints a summary under the Claude Code prompt. Three things bother him: the text looks cramped, he wants it to re-run on a timer, and the vim mode shows twice because his script prints it too.

All three have an optional field in Claude Code's `statusLine` setting, an object that needs `type` set to `"command"` and a `command` string. `padding` sets spacing as a number of characters. `refreshInterval` adds periodic re-runs, in seconds, with a minimum of `1`. The Boolean `hideVimModeIndicator` hides the built-in vim mode indicator when the script renders `vim.mode` itself.

```json
{
  "statusLine": {
    "type": "command",
    "command": "~/my-status.sh",
    "padding": 2,
    "refreshInterval": 5,
    "hideVimModeIndicator": true
  }
}
```

When `allowManagedHooksOnly` is on, or `disableAllHooks` is set outside managed settings, only the managed settings value runs.